The archive download in the Plugins API retrieves a plugin version's files so that a Claude Enterprise organization can review them:

```
GET /v1/organizations/plugins/{plugin_id}/versions/{version}/content
```

Those files are encrypted with the organization's customer-managed encryption key when the organization uses one. With the key unavailable, the download returns `400` and the code `cmek_key_disabled` or `cmek_key_network_blocked`, and `503` is another possible response. This differs from ordinary reads and lists, which normally still succeed during the outage, although with five encrypted fields set to `null`.